# The personal usage page on Claude Enterprise

Claude Enterprise plans give individual members a way to look at their own activity. A member who holds a usage-based seat opens Settings > Usage, either in Claude on the web or in Claude Desktop. The page reports on that one person and shows nothing about colleagues. Two groups get a different Settings > Usage page instead: seat-based users, and users in organizations with FERPA or HIPAA protections.

## What the page contains

The page shows the member's spend for the current month. If a monthly spend limit has been set for the member, the limit appears too, along with when it resets. A breakdown gives the member's share of requests by product and by model for the month. The page also lists the devices signed in to the account, and the member can sign out of other browsers and apps from that list.

An hourly view shows when the member used Claude during the current week. A member who also used Claude the week before sees how the two weeks compare. Recent activity can take a few hours to reach this view.

Member analytics is an organization-wide setting that governs the detailed parts of the page. When an organization turns it off, the hourly view and the product and model shares are hidden.

## What viewing does and doesn't do

Looking at the page has no effect on a member's limits, plan, or billing. The information is also not exclusive to the member, since the organization's admins may see that person's usage in analytics and spend reports.